**Q: Stale price on an item. Worth asking the vendor about it in the order email, right?**

Right. The inventory-planner skill in Anthropic's Small Business plugin recommends putting a price question in the vendor email when the last known price is stale. Its sample wording is "is this still USD 14.80 a case?" The skill's argument is that the question costs one line and prevents a variance that `ap-processor` would otherwise flag when the bill arrives. `ap-processor` is the skill that runs the three-way match, comparing what was ordered, what showed up and what was billed. In the inventory-planner's worked example, the email to the owner's rep asks whether the filter price still holds.